**The Miro connector for Claude: an overview**

Miro is a connector listed on the claude.com marketplace under the tagline "Access and create new content on Miro boards". Its purpose has two halves. Once Claude is connected to Miro, it can summarize boards that already exist, and it can build new ones from scratch. The listing pitches the connector for workshops, sprint planning and product strategy sessions, with Claude generating layouts, frames, sticky notes, images, docs, diagrams, tables and more.

The reading half can begin with a link. A user drops the URL of a Miro board into Claude, and Claude pulls out the themes, decisions and open questions. The listing names three kinds of board for this: retros (short for retrospectives), planning sessions and strategy maps. Search is also available, and it reaches across every board that the user has access to.

The building half starts from nothing. According to the listing, Claude generates ready-to-run layouts for retros, sprint planning and product strategy, assembled from frames, sticky notes, cards, tables, docs and images.

Among the tools that the connector exposes, five carry a board or context prefix. Three are board tools: `board_list_items`, `board_create` and `board_search_boards`. The other two are context tools: `context_explore` and `context_get`. The names echo the two halves of the tagline, since listing, searching, exploring and getting concern access to content, while `board_create` concerns making something new.